**We ship one product to customers on both AWS and Azure. Is there a set of Claude models that can resume long responses everywhere we deploy?**

Six models are listed for the Resumable Messages beta on all four of Amazon Bedrock, Amazon Bedrock (bedrock-runtime), Claude Platform on AWS and Microsoft Foundry (hosted on Azure):

- Claude Opus 5.5
- Claude Opus 5
- Claude Opus 4.8
- Claude Sonnet 5.5
- Claude Sonnet 5
- Claude Haiku 5.5

Resumable Messages let one assistant turn span several requests through a resumption token. Two conditions apply on the Bedrock side. Neither Bedrock offering has the feature in AWS GovCloud, and bedrock-runtime supports it through InvokeModel only, not Converse.